**A remote folder is turned away at session start**

A graduate student keeps her simulation code in a folder inside WSL. She starts a worktree session for it in the Code tab of Claude Desktop, so that the session gets its own Git working copy. The session used to begin; now the folder is refused.

This follows from Claude Desktop v5.1231.0 (2026-11-10), which changed worktree sessions on SSH and WSL hosts. A folder whose `.git` Git can't use is refused in most cases. Before that release, such a session started without a worktree, which is why her earlier sessions in that folder appeared to work.

The card shown for the refusal says why, so she reads it first to learn what is wrong with the folder's `.git`.